Lena tutors adults preparing for a geography exam. She has been copying chat answers into blank slides and word-processor pages, then fixing the layout line by line. What she wants is a deck she can present and handouts she can print.

In Claude Cowork, she should first make sure the model picker is set to Opus 5.5, since Claude Opus 5.5 fits work that starts from a dense page image and ends in a set of documents. With file creation, Claude returns actual files instead of text to paste: the slide deck arrives as a real .pptx file, and the leveled handouts arrive as real .docx files.

Lena attaches the textbook page as a photo, scan or PDF, adds the learning objectives, and states how many handouts she needs, what changes between them and what stays the same.